**Q: I only plan to DM my bot for the Claude Code Discord plugin, so I can skip adding it to a server, right?**

No. Discord won't let you DM a bot unless the two of you share a server, so the invite is still needed. In the Discord Developer Portal, open **OAuth2** → **URL Generator**, select the `bot` scope and set the integration type to **Guild Install**. Open the generated URL and add the bot to any server you belong to.

The bot permissions the setup lists are View Channels, Send Messages, Send Messages in Threads, Read Message History, Attach Files and Add Reactions. DM-only use technically needs none of them, but enabling them now saves you a return trip if you want guild channels later.